Looking for working sample code that shows how a driver, the component that operates a browser for Claude, can control Chromium? Anthropic publishes one for its beta SDK browser toolset, written in both TypeScript and Python and built on CDP, the Chrome DevTools Protocol. Keep in mind that it is not production code. You can find it in the `browser-toolset` folder of the anthropics/claude-quickstarts repository on GitHub.